# A tour of terminal personalization in Claude Code 2.1.118 and 2.1.119

Start with color. On April 23, 2026, Claude Code 2.1.118 opened `/theme` to named custom themes, which a user could create and switch between from that command. People who prefer a text editor could work on the JSON files under `~/.claude/themes/` directly, and a plugin could deliver themes of its own in a `themes/` directory.

Next comes editing. Vim mode, which gives the prompt input vim-style keys, gained two modes in 2.1.118: visual mode on `v` and visual-line mode on `V`. Both came with selection, operators and visual feedback. The follow-up release of the same day, 2.1.119, adjusted the Esc key: pressing it in INSERT mode stopped pulling a queued message back into the input, and a second press of Esc interrupts.

Where do such preferences end up? From 2.1.119, the values chosen in `/config` (theme, editor mode, verbose and others) were persisted to `~/.claude/settings.json`. They also joined the override precedence among project, local and policy settings, so they are weighed against those layers.

Two further options from 2.1.119 affect the top and bottom of the screen:

- **Startup logo.** The `CLAUDE_CODE_HIDE_CWD` environment variable keeps the working directory out of the logo shown at launch.
- **Footer.** The `prUrlTemplate` setting redirects the PR badge from github.com to a custom code-review URL.

One of these is an environment variable and the other a setting, so they are configured in different places.